Tomás, a hobbyist who writes small JavaScript tools, wants Claude Code to show something of his own while it works, but he can't tell when his code would get a chance to draw or where it is allowed to put anything.

In a Claude Code mod, each place the mod can draw is called a render site. A pane, the band above the prompt, and the spinner are examples. Whenever Claude Code is about to draw one of these sites, it fires the `ui.render` event, and the hook the mod registered for that event returns what should appear there. Tomás therefore supplies a hook and lets Claude Code call it:

```javascript
on('ui.render', { component: 'Pane' }, async ($, e, next) => {
  // Skip panes that belong to other mods
  if (e.requestId !== 'hello-tabs') return next(e)
  const { Text } = $.ui.resolve(e)
  return Text({ children: ['This is the first tab.'] })
})
```

The value his hook returns becomes the pane's content.